**Async tools remove the timeouts, don't they? I have a 20-minute job.**

They don't. Enabling async tools on a Claude Managed Agents session lets the agent carry on while calls run, but each call keeps its time limit. For `bash` that is about 5 minutes. A custom tool served by `EnvironmentWorker` or by the session tool runner gets 325 seconds.

Your 20-minute job fits neither. Make it a custom tool that your own code answers without either helper, because such a call has no limit. Start the work when the `agent.custom_tool_use` event arrives, and send a `user.custom_tool_result` carrying the call's ID in `custom_tool_use_id` when the job finishes.